Repetition is the clue when a customer-managed encryption key is behind failed transcript reads in the Compliance API. If the messages endpoint for local sessions (those run on users' machines) keeps answering with the "Captured content" 503 for an organization that has such a key, halt that organization's transcript walk and look up the key in your key management service. The message text gives no hint, since transient failures use identical words. Watching for `not_captured` will not help either, because an unusable key is never reported that way.